A former accountant who has moved into stock research wants to know how a report will show the share price and the company's revenue, margins and cash.

In Task 4 (Chart Generation) of the initiating-coverage skill from Anthropic's anthropics/financial-services repository, two report sections cover this ground. The Investment Summary section has a single chart, chart_01 Stock Price Performance, spanning 12-24 months. The Financial Performance section has six:

- chart_02 Revenue Growth Trajectory
- chart_03 Revenue by Product, a stacked area chart
- chart_04 Revenue by Geography, a stacked bar chart
- chart_10 Gross Margin Evolution
- chart_11 EBITDA Margin Progression
- chart_12 Free Cash Flow Trend

Charts 03 and 04 are mandatory. The price chart uses external market data, while the six performance charts come from the Task 2 financial model.